**Output files of the Intake & Assessment subskill**

Intake & Assessment, Subskill 1 of the Prior Authorization Review skill in the anthropics/healthcare repository, creates two output files. The first, `waypoints/assessment.json`, is the consolidated assessment of the prior authorization request. The second, `outputs/audit_justification.md`, is a detailed medical necessity justification written for audit. Both paths are listed for the user in the summary shown when the subskill completes.